A warehouse systems developer wants Claude, working from Slack, to both look up and change records in an inventory service that demands a key. She asks how the key gets onto Claude's requests.

She adds it to a Bundle with Create Bundle Credential in the beta Claude Tag API:

```
POST /v1/organizations/claude_tag/bundles/{bundle_id}/credentials
```

Once the credential is in place, sessions using that Bundle can reach the credential's hosts and paths, and every HTTP method is open to them, so writes work as well as reads. Claude Tag attaches the credential to those requests.

One limit matters if the sessions run in an Anthropic-hosted environment. There, this behavior does not extend to Claude's fetch tool, nor to API requests and Git operations on GitHub. She should not count on the credential for those kinds of traffic.